Under `limited` networking, the deny-by-default policy of a Claude Managed Agents environment, two configuration mistakes end in a 400 response. One involves MCP: creating a session for an agent that declares MCP servers fails when those servers are permitted neither by `allow_mcp_servers: true` nor by entries in `allowed_hosts`, and the error names the blocked hosts. The other involves `packages`: the request fails unless `allow_package_managers: true` is set, and putting the registry in `allowed_hosts` does not prevent it.